A reader with no context is the audience for an oncall handoff report in the claude-tag-oncall plugin (anthropics/claude-tag-plugins). Sentences are therefore plain and short, users are described before metrics, metrics are glossed, acronyms are expanded, and each diagram or chart goes out as a separate message with a caption. These practices come from the `oncall-handoff` skill under the heading "How to write it — simple, for a reader with no context". The skill's report template applies them to all of its sections and adds its own format checks over them.